**Shift+Enter in Claude Code over SSH or in a less common terminal?**

*I run foot on one machine and Alacritty on another, frequently over SSH. I'd written off Shift+Enter and the Ctrl+Shift shortcuts as unavailable in my setup.*

Try them again on Claude Code 2.1.269 or later. That release, dated September 11, 2026, improved keyboard support over SSH and in terminals that Claude Code doesn't recognize. The deciding factor is whether the terminal answers the kitty keyboard query. Terminals that do answer it got Shift+Enter and Ctrl+Shift shortcuts. Both of yours were named as examples, with a version condition on one: foot qualifies, and Alacritty qualifies from 0.16 onward, so check which Alacritty version you have.